A skier asks a resort's chat assistant whether the summit chair is running, and the answer has to come from a live lookup, right now. The assistant uses Claude Fable 5.2, which returns a 400 error for forced `tool_choice`, and rewriting the system prompt would break the conversation's thinking blocks.

A mid-conversation system message handles this on platforms that offer the feature. It is a `role: "system"` message appended after the latest `user` turn. It should do three things: name the tool, say the call is required for this turn, and tell Claude to open its response with it. For example: "Calling `get_lift_status` is required for this turn. Open your response with that call."

Nothing earlier in the conversation changes, so prompt cache hits and thinking blocks from previous turns stay valid.